Sailors planning a long passage see a status line such as "paused while writing" or "paused while thinking". The app derives it from the unfinished piece that Claude returns, but now and then there is no piece and the line goes blank.

In Resumable Messages (beta, header `resumption-2026-10-08`), that piece comes from `incomplete_content`, the list that shows the incomplete block when a response stops at `max_tokens` or the server timeout. The list is empty in two situations. The stop may land between blocks, leaving nothing incomplete. Or it may land inside a `redacted_thinking` block, which has no incomplete type to be listed under.

An empty list therefore doesn't prove that the stop fell on a block boundary. The app can show a plain "paused" label, and read `stop_details.resumption` for type `available` to learn whether the turn can resume.